**Decision Guide: Practical Choices When Using Voyage Embeddings**

The Claude Cookbooks include a guide to text embeddings, `third_party/VoyageAI/how_to_create_embeddings.md`, built around Voyage AI, the provider Anthropic has partnered with for embeddings. Embeddings are vectors of floating point numbers that represent strings, and comparing them supports search, recommendations and anomaly detection. Four situations come up in the guide's closing material.

**If you need the token count of a text before embedding it,** use `count_tokens` on a `voyageai` client, passing the string in a list:

```python
import voyageai

vo = voyageai.Client()
total_tokens = vo.count_tokens(["Sample text"])
```

For reference, the guide says that a list passed to `embed()` can currently hold at most 128 texts, with a total of at most 320K tokens for `voyage-2` and 120K for `voyage-code-2`.

**If you are choosing a distance function for two vectors,** the choice is not critical according to the guide. Most distance functions will do fine, it says, and cosine similarity is a popular pick.

**If you need the K nearest embedding vectors and the corpus is large,** the guide's recommendation is to rely on the capabilities that most vector databases have built in. For more detail on RAG with embeddings, including vector databases, it points to the Pinecone RAG cookbook, `third_party/Pinecone/rag_using_pinecone.ipynb`.

**If you want to know what Voyage embeddings cost,** go to Voyage directly. The guide lists no figures of its own and says that pricing information is available on the Voyage website's pricing page (docs.voyageai.com/pricing), where it should be checked.